**Isn't "redacted thinking" just what you get when you set `display: "omitted"`? Both come back with nothing to read.**

They look alike in a UI, yet the Claude API treats them as separate things. A `redacted_thinking` block is its own block type, with encrypted data and no text, which the API can return when part of Claude's reasoning is redacted for safety. With `display: "omitted"` you get a regular block of type `thinking` whose `thinking` field is an empty string, and its signature keeps it valid.

Tell them apart by `type`, not by the missing text. Also, filling in the blank one accomplishes nothing: text that you add to an empty thinking block before sending it back is ignored by the API.